Fine-tuning starts where pretraining ends: a pretrained language model receives more training on additional data. As a result, the model begins to represent and mimic the patterns and characteristics found in that dataset. The technique can be useful for fitting a model to one domain, task or writing style. It calls for care, both in choosing the data and in weighing how the model's performance and biases could be affected. The Claude API does not currently offer it.